**I got the TypeScript MCP tutorial chatbot running and it's sitting at "Query:". How do I start a fresh conversation, and do I have to restart it for that?**

There's no need to restart: type `clear`. The `chatLoop` method in the TypeScript client of the "Build an MCP client" tutorial reads your queries with Node's `readline`, trims each line, and checks it before anything is sent to Claude. Typing `clear` sets `this.messages`, the stored conversation, to an empty array and prints "Conversation cleared." Typing `quit` leaves the loop and exits. An empty line is skipped, and the prompt appears again. Both commands are compared in lowercase, so `QUIT` and `Clear` work too. Any other text is passed to `processQuery` as a query.